As root, Ingrid saw her installation finish without errors, but that tells her little about what an ordinary user gets. She has preinstalled Claude Desktop's remote server and Claude Code on a Linux host for SSH remote sessions.

She signs in as one of the SSH users, starts `sh`, sets `HELPER` and `CODE` to the remote server and Claude Code versions, and runs:

```bash
P=/usr/libexec/claude-desktop-ssh
stat -c '%U:%G %a %n' / /usr /usr/libexec "$P" "$P/srv" "$P/srv/${HELPER:?}" "$P/srv/${HELPER:?}/server" "$P/ccd-cli" "$P/ccd-cli/${CODE:?}"
sha256sum "$P/srv/${HELPER:?}/server" "$P/ccd-cli/${CODE:?}"
```

Every `stat` line must start with `root:root` and show mode `755` or `555`. A stricter mode on `/`, `/usr` or `/usr/libexec` is fine as long as SSH users can enter the folder. The two checksums must equal those she kept from the download. If any line differs, Ingrid runs neither file, corrects the file or folder, and starts the check again.